**What actually causes a 503 on a Bundle's repository or plugin list in the Claude Tag API, and can I assume nothing was saved?**

You can't assume that. The Claude Tag API (beta, Claude Enterprise only) may have stored your change despite the error, and the cause depends on which list of the Claude Tag Bundle you called.

For repositories, either GitHub failed or refused Claude's requests, or Anthropic was unable to finish a check. Some or all of your change may be stored, so a partial result is possible.

For plugins, Anthropic was unable either to read the list or to finish a check, and the change may be stored.

In both cases, read the list again to see its real state.